Designer Yuki has mocked up a conversation picker for a code review tool. Each row shows a short description, the time it last changed, the git branch and a small label. The engineer, Ben, needs to know whether he must dig those values out of the transcripts himself.

In the Python Claude Agent SDK (`claude-agent-sdk` v0.1.51 or later), `list_sessions()` returns `SDKSessionInfo` objects, one per stored conversation. Each carries what a picker row needs: a display summary, last-modified timestamp, git branch, working directory, and any custom title or tag that has been set.

```python
from datetime import datetime
from claude_agent_sdk import list_sessions

for s in list_sessions(directory="/work/review-tool"):
    modified = datetime.fromtimestamp(s.last_modified / 1000).strftime("%H:%M:%S")
    print(s.summary, modified, s.git_branch or "-", s.tag or "-")
```

The `or "-"` fallbacks fill the cell when a session has no branch or tag.